An ebook conversion agent wrapped in `while True` has two bugs: it sometimes hands back an unfinished reply, and nothing stops it from cycling forever. The main loop of Anthropic's orchestration mode example (Claude API, Python SDK, model `claude-opus-5-6`) decides from `stop_reason` and caps its iterations at `MAX_MAIN_TURNS`.

```python
for _ in range(MAX_MAIN_TURNS):
    # ...stream the request into response...
    self.messages.append({"role": "assistant", "content": response.content})
    if response.stop_reason == "pause_turn":
        continue
    calls = any(block.type == "tool_use" for block in response.content)
    if response.stop_reason not in ("tool_use", "max_tokens") or not calls:
        return "".join(
            block.text for block in response.content if block.type == "text"
        )
    # ...answer the tool calls...
return "(hit the main loop turn limit before finishing)"
```

Every response is stored as an assistant message before anything else. `pause_turn` sends another request. The turn finishes with the joined text blocks in two cases: the stop reason is neither `tool_use` nor `max_tokens`, or the response holds no `tool_use` block. Otherwise the tool calls are answered.